**Server-side refusal fallback on the Claude API: which parameter?**

*Go service. I believed fallback after a refusal could only be wired up with middleware in my client.*

The parameter is `fallbacks`. It configures refusal fallback on the server side of the Claude API, so client middleware isn't the only route. To see it used in working code, open the `examples/` programs in the Anthropic SDK repository for your language, here `https://github.com/anthropics/anthropic-sdk-go`. Every Anthropic SDK repository demonstrates `fallbacks` this way except Rust, which leaves Python, TypeScript, Java, Go, Ruby, C# and PHP. Copy the syntax from the Go program itself rather than from another language's version.